The CodeRabbit plugin for Claude Code takes a project's own rules into account when it reviews code. Its Claude marketplace listing states that it automatically incorporates the user's `CLAUDE.md` file and the project's coding guidelines into reviews. This happens as part of the AI-powered review that a user starts in Claude Code, for example by running `/coderabbit:review` on their code changes.